**A pinning mistake to avoid when upgrading to `anthropic` 1.x**

Editing a line like `httpx>=0.27` by only adding a `2` to the package name produces a wrong requirement. The number 0.27 belongs to the release history of `httpx`, whereas its fork `httpx2` began counting at 2.0. For a Python project that imports the fork directly while using the 1.x `anthropic` SDK to call the Claude API, the correct specifier is `httpx2>=2.0`, or one that agrees with the `httpx2` version resolved for `anthropic`.